For an organization under HIPAA, Claude Code seats one mod ahead of all others, unless managed `enabledPlugins` turns it off. While it is on, a plugin or settings hook that is not the organization's cannot make its own call to an MCP or connector tool an administrator blocked. Nor can it make its own call to a tool, file or process when a managed deny rule covers that call. No prompt is shown for these refusals. This mod, shipped inside Claude Code, is `hipaa-default`.